Short on system prompt space but seeing turns end before the work is finished? With Claude Fable 5.1, the text to keep is the one that stops the model from asking about already requested work and has it perform the next steps it names; this autonomy block retains most of the benefit by itself. When length allows, Anthropic recommends adding a second piece that makes the user's request the scope of the deliverable, the "Delivering work" block, since the two mitigate early stopping together.